A computer-vision researcher named Aaliyah receives frames of shared whiteboard drawings from meetings, but each arrives as three separate buffers. She needs them in one block that her image library can process.

Zoom Meeting SDK screen share raw data comes in YUV420 (I420) format, as a `YUVRawDataI420` object with Y, U and V planes. The Zoom plugin's Windows example (anthropics/knowledge-work-plugins) stacks them in an OpenCV `cv::Mat` of `height + height/2` rows by `width` columns, type `CV_8UC1`. The Y plane from `GetYBuffer()` goes first and takes width × height bytes. The U plane (`GetUBuffer()`) and V plane (`GetVBuffer()`) follow, each (width/2) × (height/2) bytes.

```cpp
cv::Mat yuvFrame(height + height/2, width, CV_8UC1);
memcpy(yuvFrame.data, data->GetYBuffer(), width * height);
memcpy(yuvFrame.data + width * height,
       data->GetUBuffer(), (width/2) * (height/2));
memcpy(yuvFrame.data + width * height + (width/2) * (height/2),
       data->GetVBuffer(), (width/2) * (height/2));
```